`inference_hooks_configuration` describes how Inference hooks inspect an organization's prompts by asking the organization's endpoint for verdicts. The Compliance API includes it in `GET /v1/compliance/organizations/{organization_id}/settings` only while `inference_hooks_enabled` is true and an endpoint has been saved. When the setting is absent, no prompt is inspected. Roles excluded from inspection are not reflected in its value, and the endpoint address, request headers, signing secret and blocked prompt message are never included.